Last week a teammate adjusted an agent through the web console. Today a platform engineer re-runs the project's setup script, and it declines to make changes.

The project is the road trip planner quickstart in anthropics/claude-quickstarts. Its `./agents/setup.sh` runs `ant apply`, which creates Claude Managed Agents resources from files and records their IDs in `claude-lock.json`. Setup prints `refusing to apply` when a resource in that lockfile was changed, archived, or deleted in the Console. The plan says which resource is affected and why, so she reads it first.

To go ahead, she forces the apply and then re-runs setup:

```bash
ant apply --force agents environments vaults
./agents/setup.sh
```

The forced run overwrites the Console edit or creates a replacement resource, so the teammate's change does not survive.